Reading through a dashboard file, a junior analyst at a bike-share company wonders why choosing "All Regions" doesn't empty the page. No row in his data has a region literally named "all", so a plain comparison would seem to reject everything.

The explanation is a small helper in the build-dashboard skill from Anthropic's data plugin (anthropics/knowledge-work-plugins). `getFilterValue(selectId)` reads the dropdown's value and converts `'all'` to `null`:

```javascript
function getFilterValue(selectId) {
    const val = document.getElementById(selectId).value;
    return val === 'all' ? null : val;
}
```

The skill's combined filter method, `applyFilters()`, only tests a row against a filter when that filter has a value:

```javascript
if (region && row.region !== region) return false;
```

With `region` set to `null`, the condition is skipped, so an "All" selection applies no region filter. Any other choice returns the selected value, and rows that don't match it are excluded.